Every quarter, an automated job at a parcel-locker company swaps the credentials stored in its secrets manager. The developer adding a Claude-powered reply drafter for locker complaints sees that the longest preset lifetime is 30 days, which would end well before the next swap.

**Never** is the expiration choice meant for this arrangement on Claude Platform. It's intended for a Developer API key (the secret sent with each request to Claude) that is kept in a secrets manager and rotated by the team itself. The developer selects it while creating the key on the Claude Console's API keys page, and replacing the key on schedule is then the company's own job.

Two conditions apply. The expiration can't be changed after creation. An organization with a maximum expiration policy doesn't see **Never** at all, and its presets and custom dates are held to the maximum.